`computer-use-2025-11-24` is the beta header that goes with the `computer_20251124` computer use tool. On Amazon Bedrock, Claude Haiku 5.5 accepts this tool and header pair in addition to the `computer_toolset_20260801` toolset. The option is stated for Amazon Bedrock specifically. It should not be confused with the older `computer_20250124` tool from Claude Haiku 4.5, which Claude Haiku 5.5 rejects with a 400 error.